**Is it my Python code or my federation config? My EKS pod isn't reaching the Claude API and I want to take the SDK out of the picture.**

Perform the Workload Identity Federation exchange by hand from inside the pod. Read the projected token and send it as `assertion` to Anthropic's token endpoint:

```bash
JWT=$(cat "$ANTHROPIC_IDENTITY_TOKEN_FILE")

curl -sS https://api.anthropic.com/v1/oauth/token \
  -H "content-type: application/json" \
  -d @- <<JSON
{
  "grant_type": "urn:ietf:params:oauth:grant-type:jwt-bearer",
  "assertion": "$JWT",
  "federation_rule_id": "$ANTHROPIC_FEDERATION_RULE_ID",
  "organization_id": "$ANTHROPIC_ORGANIZATION_ID",
  "service_account_id": "$ANTHROPIC_SERVICE_ACCOUNT_ID",
  "workspace_id": "$ANTHROPIC_WORKSPACE_ID"
}
JSON
```

If the exchange works, the response holds an `access_token` that starts with `sk-ant-oat01-` and an `expires_in` value given in seconds. That shows the token and federation settings are accepted, so you can turn to the application code.